**Assorted client and API additions in the Anthropic TypeScript SDK, 2026**

These Anthropic TypeScript SDK versions each introduced the feature shown:

| Version | Date | Addition |
|---|---|---|
| 0.88.0 | 2026-04-10 | Vertex EU region |
| 0.90.0 | 2026-04-16 | Token budgets and `user_profiles` |
| 0.92.0 | 2026-04-30 | Setting headers via env |
| 0.99.0 | 2026-05-27 | Custom file size caps |
| 0.118.0 | 2026-08-18 | Helpers for accessing the workspace ID in response headers |